**Glossary: sensitivity label terms for Compliance API users**

These terms come up when a Claude Enterprise organization reads file labels through the Compliance API.

**MIP label.** A sensitivity label, such as Confidential, with which an organization classifies a file in Microsoft Purview Information Protection. The Compliance API shows these labels for Word, Excel, PowerPoint, and PDF files that members upload to a claude.ai chat or project.

**Label at upload.** The label that a file had when it was uploaded, which is what the API reports. Anthropic takes it from the file itself, so nothing has to be configured in Microsoft Purview. Anyone able to edit the file can alter or strip the values beforehand.

**Label locations.** Three places can carry the `purview_sensitivity_labels` field: Get file metadata for files in chats, the `files` entries returned by Get chat messages, and three Activity Feed activities, named `claude_file_uploaded`, `claude_project_file_uploaded`, and `claude_project_document_uploaded`.

**Beta availability.** Label reporting is in beta for Claude Enterprise, and there is no switch to enable. Not every organization receives it. Those on a HIPAA-ready Enterprise plan and those with zero data retention are among the ones that don't.

**`label_id`.** The GUID that identifies a label in each entry of the `labels` array.

**`label_name`.** The name of the label as stored inside the file, when one is returned. It doesn't always match what Microsoft Purview displays.

**Display name.** The name under which Microsoft Purview shows a label. To get it, list your labels in Microsoft Purview and match each one to a `label_id`.

**Label check.** The part of Inference hooks that you use to allow or deny uploads according to their label. The Compliance API field reports labels, while label checks are the tool for deciding whether an upload goes through.